Farida leads the IT platform team at a regional bank. Several departments have built their own AI agents, and she wants to keep watch over all of them from Claude, which her team already uses. She looks for a plugin that covers this.

The Claude marketplace lists one from MuleSoft, at claude.com/marketplace/plugins/mulesoft. Its tagline matches her goal closely: "Govern, manage, and observe your entire Agent ecosystem." The plugin is an MCP (Model Context Protocol) server, and the listing says it helps teams scan, discover, govern and manage their whole API, agent, MCP and LLM ecosystem. To start, Farida opens the listing page and selects "Add to Claude", which opens in a new tab.